**`./scripts/test` in anthropic-sdk-typescript**

`./scripts/test` runs vitest at the root of anthropics/anthropic-sdk-typescript and then in each platform package. Extra arguments reach the root run only. The command below therefore narrows the root run, and the platform packages' suites still follow it:

```sh
./scripts/test tests/lib/parser.test.ts
```

The repository is a single pnpm workspace, defined in `pnpm-workspace.yaml`, and only the root `package.json` pins `packageManager`.